**Holding a task open until it meets its criteria**

A task in Claude Code sometimes should not count as done until the test suite passes or a lint check succeeds. The place to apply such a requirement is the moment the task is being marked complete, before it closes. Claude Code fires a hook event at that point, and a user-defined handler can run the checks there. The event is called `TaskCompleted`.